Amara generates typed bindings for her team's internal client library. Going through the Claude API's mouse and keyboard actions, she wants to know whether settings are adjusted through one shared object or separately for each action.

The Claude API beta Messages reference defines config override objects per action for the computer toolset. Each is described as that action's config overrides. `BetaComputerHoldKeyConfig` belongs to `hold_key`, `BetaComputerKeyConfig` belongs to `key`, `BetaComputerLeftClickConfig` belongs to `left_click`, and `BetaComputerLeftClickDragConfig` belongs to `left_click_drag`. Other computer actions have such objects too, for example `BetaComputerDoubleClickConfig` for `double_click`.

These are separate from the input types, such as `BetaComputerKeyInput`, which describe what a single call does. Amara maps each action name to its own config type and takes care with the two similar names: the click and the drag each have their own object.